A computer science student has two terminal windows open. In one, Claude Code is helping with a compiler assignment over a live remote link. In the other, she types `/logout` while tidying up. Back in the first window she finds:

```text
Remote Control disconnected — Signed out of Claude — run /login, then /remote-control
```

Claude Code's Remote Control renews its short-lived connection credentials with the saved claude.ai login. `Signed out of Claude` means she signed out on this machine, and running `/logout` in another terminal is one way to do that. With no saved login left, Claude Code has nothing to renew the connection with, so it stops Remote Control. Her local session keeps running.

She runs `/login`, then `/remote-control`. Before v2.1.238, Claude Code reported this case as `JWT refresh failed: no OAuth token — run /login`.